The `attempts` list in Python fallback credit recovery (Claude API beta, `fallback-credit-2026-07-01`) holds the retries to send to another model after a refusal. Three signals build it. A `fallback_credit_token` in `stop_details` enables both token retries, a `fallback_has_prefill_claim` of `false` removes the continuation of the partial response, and server tool blocks remove the tokenless retry. Here `details` is `response.stop_details`, and `continuation` turns the partial content into an assistant message.

```python
token = details.fallback_credit_token
if token:
    if details.fallback_has_prefill_claim is not False:
        attempts.append(([*messages, continuation(response.content)], token))
    attempts.append((messages, token))
types = {block.type for block in response.content}
if types.isdisjoint({"server_tool_use", "mcp_tool_use"}):
    attempts.append((messages, None))
```